Skill files sit under `sandbox/` in the claude-quickstarts `openshell-policy/` demo, and a plain `ant apply .` would mistake them for skill resources. The demo therefore applies only the `agents` and `environments` it names, after which the worker environment is mapped to the `hello` profile. The environment key stays in the user's hands: they mint it in the Console and store it in `openshell-policy/.env`, and the CLAUDE.md runbook for these demos instructs Claude not to echo it. The command that creates the resources and the mapping is `make apply ANT_FLAGS=--yes`.